**Can I subscribe to an MCP event type and ask for just the last 10 events?**

No. The MCP Events extension (SEP-3415, created 2026-10-05, Final) bounds replay only by a time floor, `maxAgeMs`, and has no count bound such as "the newest N". Starting from a point in time is the primitive that replayable systems have in common: Kinesis has `AT_TIMESTAMP`, JetStream has `by_start_time`, Kafka has `offsetsForTimes`, and RabbitMQ, Pulsar and Pub/Sub can seek to a time. A count bound has two problems. It needs a backward seek that many upstreams cannot do cheaply, and it is ambiguous about which end the count starts from. Replay itself is optional per event type.